While writing up how his team's automation works, a tech lead needs to explain when a helper agent's final report gets checked before the main agent relies on it. In auto mode, Claude Code 2.1.271 changed that step. A subagent, which is an agent working on behalf of a caller, now reports back through a dedicated hand-back call, and the safety classifier reviews that call.

Before this release, the subagent's last message was reviewed after the fact. His write-up should describe the newer arrangement for 2.1.271: the report travels through its own call, and the review attaches to that call. The change was made for auto mode, so his description should state that condition.